An airline catering company's script reads Claude activity events successfully, then fails the moment it asks which settings are in effect for the organization. It uses a key from the Admin keys page in the Claude Console.

In the Compliance API, the organizations, roles, groups and effective-settings endpoints, along with the Security posture endpoint, accept `read:compliance_org_data` or `read:org_audit`. A key with neither scope receives a 403 `permission_error` whose message includes:

```text
Needed one of: ['read:compliance_org_data', 'read:org_audit']
```

A Console Admin API key (`sk-ant-admin01-...`) created on that page can't hold `read:compliance_org_data`, so it can't read organization metadata, and making another one there changes nothing. The same error reaches a Compliance Access Key (`sk-ant-api01-...`) created without the scope. In both cases the fix is a new Compliance Access Key with `read:compliance_org_data` selected.